**We've got self-copies and a cheap reader working in Claude Managed Agents. What's the next stage once tasks need different skills?**

The third step is dedicated specialists. When sub-tasks call for different skills, create one agent per skill, each with its own model, a narrow `system` prompt and only the tools that job needs. Then list the specialists by ID on the coordinator's roster (the agents it may delegate to), next to `{"type": "self"}`. This Python example uses the beta SDK, where `reviewer` and `test_writer` are agents already created with `client.beta.agents.create(...)`:

```python
multiagent={"type": "multiagent_20261001",
            "subagents": {"type": "enabled",
                          "predefined_agents": [reviewer.id, test_writer.id, {"type": "self"}]}}
```

A roster entry is only a reference. Each specialist runs on its own `model`, `system` and `tools`, and its tokens are billed at its own model's rates.